A ceramicist who sells mugs and bowls online photographs every new glaze batch herself. Before posting, she has to shrink the shots, stamp her studio name across them, and label each one so she can find it later. She wants to know which piece of software would actually do those steps if she asked her AI agent.

In the Contenta Converter plugin from the Claude marketplace, that piece is contenta-image-processing. The listing says it converts, resizes, watermarks and tags images, and that it does so with the Contenta Converter CLI. A CLI is a command-line interface, a program operated by typed commands, and this one is invoked as `contenta`. Her three chores match three of the component's four actions: resizing, watermarking and tagging. The plugin is described as running locally on a Windows PC, so the work happens on her own computer.